**I think I found a security hole in MCP while testing. Before writing it up formally, could I post the details in Discord to see whether others can confirm it?**

Please don't. A vulnerability in the Model Context Protocol (MCP) project must never be posted in a public channel, and channels on the MCP Contributor Discord are public by default. Asking for confirmation there would mean disclosing it publicly.

The channel for vulnerabilities is security advisories, and reports follow the MCP Security Policy. Use that route instead of Discord or the issue forms in GitHub Issues, which are meant for reproducible bugs, scoped documentation tasks, and CI and release tasks.